`client.messages.count_tokens()` is the Anthropic Python SDK method for counting tokens before a request is made. It takes a `model` and a `messages` list, and the object it returns exposes the count as `input_tokens`.

```python
from anthropic import Anthropic

client = Anthropic()
count = client.messages.count_tokens(
    model="claude-opus-5-6",
    messages=[{"role": "user", "content": "Hello, world"}],
)
print(count.input_tokens)  # 10
```

In this example, a single user message saying "Hello, world" is counted for `claude-opus-5-6`, and the printed value is 10.